**No watch starts, and Claude names a forbidden command**

Suppose you type `/steward` in Claude Code so that Claude keeps working on an open pull request, and Claude replies by naming `git push` along with the settings that forbid it. The cause is a deny rule covering a command that this ongoing work, called a watch, depends on. The same block applies to the watch that follows a `/ship` review. Get agreement from the person who set the rule before you take it out of the named settings. Managed settings are different: changing a rule there is a request for your administrator.